`dream_id` is the single path parameter of the Archive a Dream endpoint in the Claude API's Dreams API, which is in research preview. It is a string with the form `drm_...`, and it identifies which dream to archive. A dream is an asynchronous job that reorganizes a memory store, and archiving hides it from the default list. The value goes into the URL:

```
POST /v1/dreams/{dream_id}/archive
```